**`experimental.evals` and `--eval-dir`**

The `experimental.evals` entry in `plugin.json` and the `--eval-dir` flag both move a Claude Code plugin's eval suite out of `evals/`, which helps when another tool already uses that directory. The manifest entry applies to every run and collaborator:

```json
"experimental": { "evals": "quality/evals" }
```

The flag applies to a single run and is passed to both `claude plugin eval` and `claude plugin eval init`, as `--eval-dir quality/evals`. When both are set, the flag's directory is used. Cases, results and `init` output all move to the chosen directory.